**Where do the Claude Security plugin's patch reviewer's instructions live?**

They are in `skills/claude-security/specs/patch-review-brief.md`, inside the Claude Security plugin for Claude Code. In the anthropics/claude-plugins-official repository on GitHub, the plugin sits under `plugins/claude-security/`. The plugin can turn confirmed findings from a scan into suggested fixes delivered as patch files, and this file is the brief for reviewing such a patch. The reviewer gets its task through a dispatch, meaning the instructions that assign it the work. That dispatch names the file, and the file counts as part of it. The brief's opening sentence says so directly: "Your dispatch names this file, and it is part of your dispatch."